**Should I feed Claude my buggy code a few lines at a time?**

I've been debugging by sending one function, waiting for the reply, then sending the next. I figured small pieces were easier on my usage. True?

**Answer:** The recommended practice is the opposite. When you want a code review or debugging help in the Claude apps, include the entire relevant code snippets in a single message. Sending them piece by piece takes more messages from your plan's allocation, and grouping related material into one message is the efficient way to work within your usage limits. Message length is also a factor in usage, so the target is everything relevant to the problem, sent together, along with a clear statement of what you want checked or fixed.